**Code review question: our Python worker for self-hosted Claude Managed Agents passes the environment key twice. Can I delete the duplicate?**

Keep both. The SDK worker setup uses `ANTHROPIC_ENVIRONMENT_KEY`, the credential for one environment's work queue, in two places. The first is the client, which takes it as `auth_token=`:

```python
import os
from anthropic import AsyncAnthropic

environment_key = os.environ["ANTHROPIC_ENVIRONMENT_KEY"]
client = AsyncAnthropic(auth_token=environment_key)
```

The second is `EnvironmentWorker`, the helper imported from `anthropic.lib.environments` that wraps the poll, dispatch and tool-execute loop. Give it the same value as `environment_key=`.

TypeScript follows the same pattern with camelCase names: `authToken` on the client and `environmentKey` on `EnvironmentWorker`.